`inference.attribution` has no place in the configuration of a self-hosted Claude Managed Agents release after 0.15.0, and neither does `CMA_INFERENCE__ATTRIBUTION`. If either one remains when you upgrade from 0.15.0 or earlier, the server doesn't start, so delete it first. In these later releases, each model call to the Claude API carries three identifiers: the session ID, the agent ID, and the environment ID.